`page` is an optional string query parameter of the Claude API's List Skill Versions endpoint, `GET /v1/skills/{skill_id}/versions`. It accepts the `next_page` token from the previous response and makes the request return the page that follows. Once a response contains a `next_page` of `null`, no more results are available and paging is finished.

```
GET /v1/skills/{skill_id}/versions?page=<next_page token>
```